**Q: My plan was to download the whole data room as a zip and hand it to Claude. Isn't that the only way to get the documents in?**

No, and a connector is the better route. In Claude Cowork, the Box connector or the Datasite connector lets Claude read the data room directly. The review then runs against the live, indexed document set. A downloaded zip captures one moment, while reading the room itself means late uploads from the seller aren't missed. With Datasite, every contract, consent, and schedule in the deal room's index is in scope.

Add a separate connector for each tool you want Claude to use. Permissions and access stay under your control.